Web fetch on the Claude API trusts client-side tool results as a URL source by default, and it does so even when the result merely repeats something Claude wrote. Examples include the printed output of code Claude produced, a command that prints its input, and an error message that quotes that input. A URL that Claude put into such a call can therefore come back in the result and become fetchable. The optional `url_sources` parameter on the tool definition lets you stop those results from counting.